**Which result is closer: 0.71 or 0.72?**

Of two search results scored 0.71 and 0.72, the one at 0.71 is more similar to the query in the retrieval-augmented generation (RAG) example from Claude Academy's course "Claude with Google Cloud's Vertex AI". Those values come from a question about what the software engineering department did last year, where the Software Engineering chunk received 0.71 and the Methodology chunk received 0.72. Smaller is closer because the numbers are cosine distance scores, returned by the course's custom Python `VectorIndex` class.